Several designers at an agency ask why an unfamiliar design system has appeared in everyone's picker in Claude. The design operations lead wants to learn who put it there and whether it was opened up to more people along the way.

The Compliance API activity `claude_artifact_type_pin_updated` (`ClaudeArtifactTypePinUpdated`) records that an artifact was pinned or unpinned for an artifact type, for example a design system pinned so every member sees it in their picker.

```http
GET /v1/compliance/activities?activity_types[]=claude_artifact_type_pin_updated
```

`action` is `"pinned"`, `"unpinned"` or `"unspecified"`, and `actor` shows who did it. `type_claude_artifact_id` is the tagged ID of the published artifact that defines the template the pin belongs to, such as the design-system template. Neither artifact named is modified, and pinning does not change who can open it, so the pin did not widen access.